For its third step, identifying themes and patterns, the synthesize-research skill in Anthropic's product-management plugin tells Claude to apply thematic analysis, which the skill calls its core method for synthesizing qualitative research. Claude is to group observations into themes, count frequency across participants, and assess the severity of impact. It is also asked to note contradictions and surprises.